Access Transparency, the Compliance API record of access to your data by Anthropic personnel, is on only for the workspace that triggered it when a platform offers Enterprise Frontier Safeguards (EFS). Your other workspaces get no records, with one exception: the case where Access Transparency is already on for your whole organization. This scope applies on Claude Platform, Claude Platform on AWS, and Claude Models on Google Cloud (Anthropic managed).